**Q: I was told Claude for Government has a built-in DLP filter that inspects prompts before they go out. Where do I configure it?**

There isn't one to configure. Claude for Government ships no inline content-inspection or data loss prevention (DLP) gate. You have two places to inspect activity instead. The first is your agency's own network proxy, which sees whatever traffic is routed through it. The second is the OpenTelemetry export from Claude Desktop, which sends tool-call metadata to your collector: the tool name, connector, outcome, duration, and approval status. That export supports review after the fact; it does not sit inline.